**So I was looking through my deployments in Terraform and noticed some text called `instructions` on a memory store. What is it for, and does the agent actually see it?**

The agent does see it. In the Anthropic Terraform provider's `anthropic_beta_deployments` data source, `items.resources.memory_store.instructions` is guidance for the agent on how to use that memory store. It is per-attachment, meaning that it belongs to this particular attachment of the store. The text is rendered into the memory section of the system prompt, which is how it reaches the agent. It is a string with a maximum of 4096 characters, and the data source exposes it as read-only.